Dynamic filtering, image resizing and programmatic tool calling are input-trimming levers on the Claude API, each with its own target. Dynamic filtering belongs to the web fetch tool and keeps boilerplate out of fetched pages. Image resizing right-sizes vision inputs. Programmatic tool calling has Claude run several tool calls from code, so that only the filtered result enters the context. The documentation for programmatic tool calling reports 24% fewer input tokens on agentic search benchmarks, along with a higher score.